**Q: Hi! A teammate mentioned the TypeScript SDK supports Google-managed data controls now. Does that cover only Google Cloud projects, and which release should I be on?**

It covers two things. Version 1.14.0 of the Anthropic TypeScript SDK, released on 2026-11-24, added Google-managed data controls for Google Cloud projects and, separately, for user profiles. Use 1.14.0 or a later version to get either of them.

That release had one more feature: support for compliance review cases, notices and items.